`design_metrics.distinct_projects_created_count` and `chat_cowork_unified_metrics.chat.distinct_artifacts_created_count` are creation counts in the Claude API's List User Activity response (`GET /v1/organizations/analytics/users`). They are exact in date-range mode, where a request spans `starting_date` to `ending_date`. Each creation belongs to exactly one day, so per-day counts never overlap and their sum over the window is the exact number of distinct creations in it. The endpoint is for Claude Enterprise organizations and requires a `read:analytics` API key.